A podcast network's search index returns hits shaped like `{url, headline, body}`, and a developer is writing the function that converts each transcript hit into something Claude can cite in its answers.

The target shape in the Claude Messages API is the `search_result` content block, which has four required fields:

- `type`: must be `"search_result"`
- `source`: a string identifying where the content came from, here the hit's `url`
- `title`: a descriptive string, here the `headline`
- `content`: an array of text blocks holding the actual content

The `body` string is wrapped in a text block inside that array:

```json
{
  "type": "search_result",
  "source": "https://example.com/episodes/212",
  "title": "Episode 212: Urban Beekeeping",
  "content": [{"type": "text", "text": "Rooftop hives need a windbreak..."}],
  "citations": {"enabled": true}
}
```

The `citations` object is optional, but citations are disabled by default, so the converter adds it to every block.